A yoga studio owner notices that her payments provider can email a pay link straight to a customer, and she asks whether that is a shortcut for chasing a late corporate client. The option is real: Airwallex's `create_payment_link` tool takes a `shopper_email` parameter that emails the link from Airwallex. The invoice-chase skill in Anthropic's small-business plugin tells Claude not to use it for reminders.

Its reason is that "the reminder is the owner's message, in the owner's voice, from the owner's mailbox," and a link emailed through `shopper_email` would come from Airwallex. The skill routes every Airwallex-sourced reminder through the owner's mail connector or returns it as copy, so the corporate client hears from the studio owner herself.